A developer testing a Claude agent that fills in travel-booking forms through computer use has saved screenshots for each test case. He opens the eval's `report.html` and sees scores and links, yet no images.

Which report builder ran explains the symptom. In the claude-api skill's build-eval workflow, the full viewer, `build-report.mjs`, has prebuilt rendering for artifacts, the files that cases consume or produce. It covers input PDFs and images, computer-use screenshots, generated HTML, SVG and plots, and files the model wrote. The runner only fills in the attachment slot.

The lite builder, `build-report-lite.mjs`, renders none of these. It links each case's trace file, and the reader opens the paths named in each attachment's `ref` directly. The lite builder is always extracted with the skill and the full one is usually absent, so he follows the trace link, finds the screenshot's `ref` and opens that file himself.